**What testing Continue with Claude calls for**

To try out the beta Claude sign-up flow for a connector, and to go through review, a team needs a person who is both a Claude Console Admin and a manager of the listing on claude.ai, using one Claude account for both. The team also needs a duplicate of the connector and of its authorization server, separate from what the listing uses. That duplicate is known as the test server.